**Quiz: true or false about the Claude API Go SDK**

**1. "A Go program has to use a typed constant for the `Model` field."**
False. The type `anthropic.Model` is simply an alias for `string`, so writing the model's id directly is valid: `Model: "claude-opus-5-6"`. Plain ids work for any model, whichever release of the Go SDK is installed.

**2. "If a model is current, my SDK release has an `anthropic.ModelClaude*` constant for it."**
False. Those constants trail behind model launches, and a particular release might define them only for models of the previous generation. The SDK's release notes are the place to confirm that a constant exists before relying on one.

**3. "Choosing among the models that have constants is a safe way to pick one."**
False again. Having a constant is no reason to select a model. Because the list can be a generation behind, decide on the model first and pass its string id.

**4. "Go developers can use tools with Claude, but not the Agent SDK."**
True. Besides the Claude API itself, the Go SDK offers tool use in beta by way of `BetaToolRunner`. The Agent SDK has no Go version yet.

**5. "The workspace for a request is set inside `anthropic.MessageNewParams`."**
False for the case where it matters. When an API key is not scoped to a single workspace, the workspace is identified by an `anthropic-workspace-id` header that you set while building the client:

```go
client := anthropic.NewClient(option.WithHeader("anthropic-workspace-id", "wrkspc_..."))
```

Here `wrkspc_...` stands for the workspace's id, and `option` comes from `github.com/anthropics/anthropic-sdk-go/v2/option`.